If no recording helper has been obtained yet, pausing or resuming simply returns false in the partner-built Zoom plugin's Windows Video SDK cloud recording example, found in Anthropic's `knowledge-work-plugins` repository:

```cpp
bool RecordingManager::ResumeRecording() {
    if (!m_recordingHelper) return false;
    
    ZoomVideoSDKErrors err = m_recordingHelper->resumeCloudRecording();
    if (err == ZoomVideoSDKErrors_Success) {
        std::cout << "Recording resumed" << std::endl;
        return true;
    }
    return false;
}
```

`PauseRecording()` opens with the same null test. Stopping behaves otherwise: a call to `m_sdk->getRecordingHelper()` fills in the missing pointer first, inside `RecordingManager::StopRecording()`.